Soil readings from forty fields arrive at a farming cooperative as a dataset, and its agronomist wants a moisture chart for each season. The developer's current workaround pastes rows into the prompt and asks Claude to describe a chart in words. A better fit on Claude Platform is the Files API paired with the code execution tool, a combination where the Files API is particularly useful: it carries inputs such as datasets and documents in, and outputs such as charts out.

The app uploads the readings once and receives a `file_id`. A Messages request sends that file to the code execution tool in a `container_upload` content block. Because the code execution tool creates the chart, the app can download it through the Files API. The uploaded dataset itself is not downloadable. Model support for such file types is documented with the code execution tool.